Two minutes after adding a new server's address to the trusted list, an engineer on a flight-delay notification service reruns a Messages API call and still gets a 403 `permission_error`. He starts to suspect a typo and considers re-entering the address.

Waiting comes first. A saved change to the IP allowlist, the beta setting that limits a Claude organization to chosen IP ranges, can take up to 15 minutes to apply. A rejection inside that window doesn't prove that the entry is wrong, so he should test again once the 15 minutes have passed.

Claude Enterprise organizations may need more patience in three places. A change there can take longer to reach connections that are already open, the Office add-ins, and Remote Tools.